Circular references, hardcoded numbers in projections, broken links between sheets, revenue totals that differ from one tab to another, and poor formatting or presentation are the five problems Claude looks for at the end of its model review. For circular references, Excel itself will raise a flag. These checks are items 6 to 10 of the ten-item Step 9 Quality Check, the last step of Task 2 (Financial Modeling) in the initiating-coverage skill of Anthropic's GitHub repository anthropics/financial-services.